The chat window of a real estate agency's site handles both casual questions and requests for viewings. Its developer maintains a keyword list ("book", "visit", "schedule") to guess when the booking function should fire, and customers keep phrasing things in new ways.

Tool use on the Claude API moves that choice to the model. A tool is a function defined in the request's `tools` array with a name, a description and an input schema. In a request to `claude-opus-5-6` with `tool_choice={"type": "auto", "disable_parallel_tool_use": True}`, Claude determines whether to call the tool from two things: the user's request and the tool's description.

The developer therefore writes a `description` stating what the function does, such as "Book a property viewing at a given time", and sends it with each message. A response with `stop_reason: "tool_use"` signals that Claude chose to call it.